A developer building a sales-reporting agent switches a self-hosted Claude Managed Agents server to `store.backend: postgres`, pastes an encryption key into the YAML settings file, and finds that the server no longer starts.

The key is in the wrong place. `store.credentials_encryption_key` encrypts the credentials stored in the database, and it is environment only, which means that the server refuses to start when the setting appears in the file. It belongs in the variable `CMA_STORE__CREDENTIALS_ENCRYPTION_KEY`, as 32 random bytes in base64.

Simply deleting it doesn't help either: without the key, the server starts only if `store.allow_unencrypted_credentials` is `true`. The Docker Compose and Kubernetes installs set the key. Losing or overwriting the only copy loses the credentials that it encrypted.